**Q: How big is the Agent Skills ecosystem? Any numbers?**

Anthropic gives two figures, both as of September 2026: 1 million Agent Skills had been published, and nearly 280 million had been installed. The first counts published skills and the second counts installs.

Agent Skills are organized folders of instructions, scripts and resources, built around a SKILL.md file, that agents discover and load on demand. Anthropic published the format as an open standard in December 2025, and it also reports that more than 70 agent platforms have integrated that standard.